**An overnight job and a risky delete**

Elena, a data engineer, starts a long cleanup in Claude Code before leaving the office. She runs it with `--dangerously-skip-permissions`, and her worry is returning to a session frozen since midnight on a question about deleting a folder.

Claude Code 2.1.281, released September 23, 2026, changed how that question behaves. In `--dangerously-skip-permissions` and in auto mode, the dangerous `rm` prompt waits 2 minutes for an answer. If nobody replies, the command is denied with a hint to rewrite it, so an unattended session keeps going. Silence never approves the removal. Elena needs no setting for this behavior. A colleague who would sooner answer every such prompt in person can turn the timeout off with an environment variable:

```
CLAUDE_CODE_DISABLE_DANGEROUS_RM_TIMEOUT=1
```